# Questions about Claude plugin directory validation messages

These answers cover the developer portal at claude.ai/directory/manage, where plugins are validated and submitted. The plugin folder is the folder that contains the manifest, `.claude-plugin/plugin.json`.

**Why does Submit for review say "Pick one plugin first"?**
Each submission carries one plugin. When a marketplace repository contains several, validate and submit every plugin folder separately.

**What does "Files in the repository the scanner won’t accept" refer to after I submit?**
That is the title used for `.DS_Store`, `Thumbs.db`, `desktop.ini`, or `__MACOSX` entries in the plugin folder. During validation, the same blocking problem shows up as a message beginning "This is a macOS or Windows system file". Remove those entries.

**Does "Couldn’t validate that repository" tell me what to fix?**
No. The file-name check, the plugin-path check, and the `.gitattributes` check all end in that one error, with no findings and no stated cause, so inspect all three.

**Nobody else uses my plugin's name. Why is it "Name is taken"?**
The same title covers names the directory reserves. It blocks a whole name that is a reserved word such as `claude`, `anthropic`, `official`, `plugin`, `mcp`, or `test`, a marketplace name reserved for Anthropic, or a name that presents the plugin as official. Combining generic words, as in `test-plugin`, leads to a hold for an Anthropic reviewer titled **Name may be confused with an existing listing**. Use your own distinctive product or project name.

**Why does a blocking finding about my manifest keys have no title?**
For findings without a title, the report states the rule in words. One such rule requires component keys in `plugin.json`, such as `hooks` and `mcpServers`, to match the plugins reference spelling exactly and to sit outside the `experimental` object.